A developer at a science newsletter is building a literature-survey agent. A fast model gathers sources and a stronger one offers direction, and he is about to draft a long system prompt explaining when to ask for help.

He can most likely skip it. The advisor tool on the Claude API (beta, header `advisor-tool-2026-03-01`) comes with a built-in description that nudges the executor, the model doing the task, to call the advisor near the start of complex tasks and when it runs into difficulty. Research tasks typically need no additional prompting, so the tool definition in the Messages API `tools` array is the starting point, shown here in Python:

```python
tools = [
    {"type": "advisor_20260301", "name": "advisor", "model": "claude-opus-5-6"}
]
```

Coding tasks differ, since executors tend to under-call the advisor there without system-prompt steering.